Would faster chart review mean sloppier data? A registry coordinator asks this before recommending any AI-assisted service to her surgical department. The measure to look at in Anthropic's Carta Healthcare case study is Inter-rater Reliability, abbreviated IRR. The case study reports that with Claude, Carta Healthcare achieves IRR scores of 98-99%, and it describes this as the healthcare industry's gold standard for data quality. These scores concern clinical data abstraction, the work of extracting answers for clinical registries from medical records. The same case study reports that abstraction time fell by up to 66% while data quality improved, so by its account the speed did not come at the expense of quality.